**Two ways to connect staff automatically**

A hospital network's desktop engineer, Tomasz, is told that users should reach the scheduling connector "without doing anything." He opens its entry under **Managed MCP servers** on the **Connectors** page of the Enterprise Admin Console and finds two similar switches.

In Claude Desktop 20.10192.0 or later, both sign a user in without a click to a server set to **Bring your own client**. They differ in who vouches for the user:

- **Auto-connect** (`oauth.autoConnect`) signs the user in with the user's Windows account.
- **Auto-connect with your identity provider** (`oauth.enterpriseManaged`) has the user signed in by the identity provider at which they sign in to Claude Desktop.

Both are off until an administrator turns them on, so upgrading Claude Desktop alone changes nothing. In an MDM or bootstrap configuration, the keys belong to the server's `managedMcpServers` entry.